A fleet maintenance app manages repair-checklist folders for Claude from a Java backend. Its developer has finished leaving the old beta header behind, but wonders how the code would opt in to some capability of those folders that is still in beta.

The folders are Agent Skills, and the SDK's beta namespace handles this. On releases that no longer send `skills-2025-10-02` (for Java, 2.59.0 and later), the namespace accepts beta names for Skills features that are in beta. The spelling depends on the language:

| Language | Namespace | How to pass beta names |
| --- | --- | --- |
| Python, TypeScript, Ruby | `client.beta.skills` | `betas` |
| PHP | `$client->beta->skills` | `betas` |
| C#, Go | `client.Beta.Skills` | `Betas` |
| Java | `client.beta().skills()` | `.addBeta()` |
| Rust | `client.beta().skills()` | `.add_beta()` |

The Skills API itself is out of beta and needs no beta name.